Inference hooks leave two things out of everything sent to a Claude Enterprise organization's AI security server: system prompts and tool definitions. The server, which returns an allow or deny verdict before inference, never receives either one. A weaker limit applies to content that a user provides outside a message. Saved preferences, project instructions, project documents and selected code are examples, and such content might not be inspected.